To locate and then read material in a legal matter from Claude, six tools are available. Matters, folders and documents are listed with `list_granted_matters`, `list_granted_folders` and `list_granted_documents` respectively, while searching goes through `search_granted_documents`. Reading is done with `read_document_text` or `read_original_document`. All six come from the LawY MCP server, part of the LawY plugin in the Claude marketplace.